**Q: I just pushed `extraKnownMarketplaces` and `enabledPlugins` through managed settings. When do developers get the plugins in Claude Code, and can they simply turn them off?**

Once the managed settings reach a machine, Claude Code registers the marketplace (the plugin catalog) and installs the plugins you set to `true` no later than the user's next session. Developers will see them listed in `/plugin`.

They can't opt out. If a user disables one of these plugins at their own scope, it still loads, because managed settings take precedence over every other scope. A plugin such as `deploy-helper@your-marketplace` set to `true` in the managed `enabledPlugins` is therefore required on that machine.